Picture a person reviewing a custom tool call in a Claude Managed Agents session. During the review, an interrupt closes the call, and the person then approves it. A basic TypeScript streaming loop, with a single stream and each call awaited inline, still executes the tool. The same holds whenever an interrupt closes a call ahead of the tool's start. Handling it takes a loop that follows call state through the session's events: the reference custom tool loop, for `@anthropic-ai/sdk` 1.19.0 or later.